**Exit code 2 from a `TaskCompleted` hook**

Exit code 2 is the blocking signal for a `TaskCompleted` command hook in Claude Code, the hook that runs as a task is being marked completed. When the handler exits with that code, the task is not marked as completed. Whatever the handler wrote to stderr goes back to the model as feedback, so the message should say what remains to be fixed:

```bash
echo "Lint checks failed. Fix them before completing this task." >&2
exit 2
```